**I've always assumed that a Claude Code session started from inside another Claude Code session never gets saved. Still true?**

That describes older versions. Before v2.1.337, Claude Code didn't save an interactive session that you started inside another one.

The case to watch for now is an outer session that has saving turned off, such as a `claude -p --no-session-persistence` run. An interactive session started inside it can show `Transcript saving is off — inherited CLAUDE_CODE_CHILD_SESSION marker`. If you see that notice, `/export` keeps a copy of the conversation. To save your next session, exit and start `claude` from your shell with `CLAUDE_CODE_FORCE_SESSION_PERSISTENCE=1` set.